**Was an expensive outlier hidden?**

A developer of a rare-book sourcing agent studies the WideSearch cost-concentration chart in Anthropic's cost-and-intelligence guide, learns that one run is absent, and suspects a costly result was dropped to tidy the picture.

The stated reason is a record-keeping gap. The chart comes from a web-research benchmark run of 20 problems, 3 runs each, on August 3 to 4, 2026, costed from per-request billing records. It includes 59 of the 60 runs. The sixtieth had no cost recorded with its result, so it was left out. Its billed amount is known: $10.91 USD of the $432.31 USD total, or about 2.5%.

Anyone quoting the chart should say "59 of 60 runs" and remember that $432.31 includes the omitted run. For the book agent, storing each job's Claude cost next to its result avoids the same gap.